A university lab is winding down a literature-review tool that has its own workspace in the lab's Claude Console organization. Before shutting it off, the developer wants to see which keys scoped to that workspace are still switched on.

The Claude Admin API lists API keys with filters. In the Python SDK, `client.organization.api_keys.list` accepts `status="active"` and a `workspace_id`, along with `limit` as the page size. Each key has an `id`, a `name`, and a `status`. Keys scoped to the whole organization aren't returned under a `workspace_id` filter, so seeing those takes a call without it.

```python
import anthropic

client = anthropic.Anthropic()

api_keys = client.organization.api_keys.list(
    limit=10, status="active", workspace_id="wrkspc_01JwQvzr7rXLA5AGx3HKfFUJ"
)

for api_key in api_keys:
    print(f"{api_key.id}: {api_key.name} ({api_key.status})")
```